Dmitri manages workplace tools at a logistics firm. His automation must manage Zoom chat channels for everyone on the account, and it has to invite and remove members through groups as well as one by one.

He needs `chat_channel:write:admin`, a classic Zoom OAuth scope described as "View and manage all users' team chat channels". According to the scopes reference in the Zoom plugin of Anthropic's knowledge-work-plugins repository, it covers the same channel management APIs as the user-level `chat_channel:write` and lists seven more. These are Get retention policy of a channel, Update retention policy of a channel, List account's public channels, List the members of a mention group, Invite channel members (Groups), List channel members (Groups), and Remove a member (group).

The last three are the group APIs Dmitri was looking for, so he requests the admin scope.